**`tags.claude_apps[<key>]` and date-range limits**

A `tags.claude_apps[<key>]` entry in `group_by[]` affects the date-range limits of `GET /v1/organizations/analytics/usage`, a beta Claude API endpoint. One such key counts as grouping by Project. Placed beside `claude_project_id`, it needs daily buckets or no buckets. Placed beside a Project tag (`tags.claude_project[<key>]`) or another `tags.claude_apps[<key>]` key, it counts as another dimension for those date-range limits, though not toward the 5 dimensions that `group_by[]` allows.

```
group_by[]=claude_project_id&group_by[]=tags.claude_apps[cost_code]
```